**Half our Claude API traffic bills linked customers and half doesn't. Which calls get the Linked billing beta value, and what is it exactly?**

The beta header value is:

```
user-profiles-billing-2026-10-01
```

Only requests that send `billing_policy` need it. Calls that leave out `billing_policy` don't require the header.

The header reflects the feature's status. Linked billing is in beta on the Claude API, and Claude Platform OAuth is a Beta Service: prerelease software provided under your agreement with Anthropic, such as the Commercial Terms of Service, and the Service Specific Terms. Endpoints, parameters and behavior can change during the beta, and it might not be suitable for production use.